The network at Yuki's publishing house lets devices go out only through a proxy. She asks whether editors can keep running tasks in Claude Desktop on third-party (3P) if direct connections to Ubuntu's update servers stay closed.

They can. The virtual machine that runs the shell commands of tasks checks about once a day, while running, for security updates to its operating system: at `archive.ubuntu.com` and `security.ubuntu.com` on x64 devices, and at `ports.ubuntu.com` on Arm devices. These requests connect directly from the device and don't use the proxy. If the firewall blocks the hosts, tasks keep working.

The cost is in patching. With the hosts blocked, the virtual machine's operating system gets updates only when a Claude Desktop update brings a new version of the virtual machine.